Hana is the CTO of a logistics software company that cannot staff a team for AI coding tools. Her engineers use Claude Code, yet nobody knows who may change a shared setting or approve a plugin.

Anthropic's May 14, 2026 article on Claude Code in large codebases gives a minimum viable answer for organizations without a dedicated team: a DRI, meaning one person with ownership over the Claude Code configuration. That person needs the authority to make calls in four areas: settings, permissions policy, the plugin marketplace, and CLAUDE.md conventions. CLAUDE.md is the context file that Claude reads automatically each session, and plugins are bundles of skills, hooks and MCP configurations.

The DRI also carries the responsibility to keep these current. Hana's step is to name one engineer, give that engineer decision rights over all four areas, and make ongoing upkeep part of the assignment.